**Q: I've got a pile of old stream recordings and a few videos that are just public links online. Can Claude cut short clips out of those with the Restream plugin, or does it only work on live events?**

It works on recorded material. The Restream plugin in the Claude marketplace can turn three kinds of input into shareable clips: event recordings, stored videos, and public video URLs. Your past stream recordings fit the first kind, and your online links fit the third. Once clips have been generated, the plugin also lets you browse them and download them. The tools involved include create_user_clips_project and create_user_clip_download.